A beekeeping log assistant has the Claude API summarize each season's older entries. Its developer now wants requests to fail loudly whenever earlier reasoning no longer matches the chat, and wonders whether the one beta header already in the code is enough.

It isn't. The control she wants is `thinking.block_binding.prefix_mismatch_behavior`, which decides what happens when a resent thinking block fails the check against the conversation that produced it. That setting needs the `thinking-binding-controls-2026-08-01` beta header. With compaction, it goes alongside `compact-2026-09-04` and does not replace it. In the Python SDK:

```python
response = client.beta.messages.create(
    model="claude-fable-5-1",
    max_tokens=8192,
    betas=["compact-2026-09-04", "thinking-binding-controls-2026-08-01"],
    thinking={
        "type": "adaptive",
        "block_binding": {"prefix_mismatch_behavior": "error"},
    },
    messages=history,
)
```

Here `history` is the list of messages. With `"error"`, a failing block produces a 400; with `"drop_block"`, the request succeeds without that block.